Seeing a completed edit together with its entire file, inside the diff editor, is the job of Open diff in the new look of Claude Code's VS Code extension. Jumping to a file that a search turned up works through links listed beneath the Grep or Glob row. Claude Code 2.1.336 delivered both improvements.